A retry limit belongs in any hand-written loop that runs client tools for the Claude API. The reason is that a reported failure can lead to another attempt: Claude might issue a fresh `tool_use` block for the tool that just failed. The trigger for such a repeat is a `tool_result` block that your code returned with `is_error` set to `true`.